**Phrases that point to the Zoom WebSockets reference**

Five phrases are listed as triggers for one skill in the partner-built Zoom plugin for Claude: "zoom websockets", "websocket event subscription", "persistent zoom events", "low latency zoom events" and "zoom websocket connection". The file they lead to is background material on persistent Zoom event streams and is not intended as a first stop. Workflow routing comes first, and Claude should consult the file only if WebSockets plausibly beat webhooks for the job. That skill is `setup-zoom-websockets`.